Consider a conversation that starts on Claude Fable 5.2, which has preserved thinking, and continues on a Claude model that lacks it. The second model gets no effect from the enforcement setting, yet its Messages API response still lists blocks dropped by the separate model check, the test of whether a model can read a given `thinking` block. As long as all models in the route accept the object with the thinking type in use, and the `thinking-binding-controls-2026-08-01` beta header is present, the harness can keep sending `block_binding`.